An IT administrator, Gwen, has approved only one older Opus version for her company's Claude Code users on the Anthropic API. Several developers like having Opus plan and Sonnet implement, and they ask whether her list will break that habit.

They are using the `opusplan` alias, which uses `opus` in plan mode and `sonnet` for execution. On the Anthropic API and Claude Platform on AWS, if the `availableModels` allowlist blocks the Opus version that `opusplan` would plan with, plan mode uses the newest allowed Opus version. With this list, planning runs on Opus 4.6:

```json
["sonnet", "claude-opus-4-6"]
```

The substitution has a condition: the list must also allow the user's default Sonnet version. If no version qualifies, plan mode uses Sonnet. Gwen should therefore keep both an Opus version and the default Sonnet version on the list if she wants Opus planning to continue.